# How to list local sessions around a range that will not load

The Compliance API local session list endpoint returns sessions that ran on users' machines. It can refuse a request with this 503:

```text
The local-sessions index cannot currently evaluate retention overrides for this page. Try again later.
```

At least one session in the range falls under a retention or data-handling setting that could not be evaluated yet. The cause lies in the data and settings of the organization that ran the session, not in load. The words `for this page` mark the list endpoint; retrieve and messages calls say `for this session`.

There are two ways forward.

**Narrow the window**

1. Shorten the `created_at` window and send the request again.
2. Keep shortening until a request succeeds. For a failing week, try days 1 to 3 and days 4 to 7, then split whichever part still fails.
3. Export what succeeds and write down the range you left out.
4. Export that range separately on a later run.

**Start over later**

1. End the walk.
2. On a later run, send the list request from the beginning, omitting `page`.

Do not store the last `page` token and resume from it a day or more later. The list endpoint still accepts a token older than 24 hours, but evaluates it again against the current retention boundary, and the resumed walk can miss sessions. Messages cursors differ: they expire 24 hours after the first page of the walk. Whichever endpoint failed, the later retry begins without `page`.